**Our OAuth issuer is on `www` but tokens come from our `api` subdomain. I heard Claude's Enterprise Managed Auth needs them on the identical host. True?**

They don't need the same host. For Enterprise Managed Auth, the auto-connect feature for connectors on Claude Team and Enterprise plans, `token_endpoint` must be on the same registrable domain as `issuer`. A token endpoint of `https://api.example.com/token` is fine for the issuer `https://www.example.com`.

Your authorization server metadata has a second condition: `issuer` must match the URL that Claude fetched the metadata from, as RFC 8414 section 3.3 describes. If your MCP server is behind an MCP tunnel, an extra rule applies, and both values must use a hostname on the connector's tunnel domain.